A platform engineer, Dmitri, runs Claude Code inside a throwaway container for nightly test triage. The container holds only an API key. He added `CLAUDE_CODE_SYNC_SKILLS=1`, hoping that his triage instructions from claude.ai would come down, and nothing arrived.

That setting can't supply a missing account. With or without `CLAUDE_CODE_SYNC_SKILLS`, a Claude Code terminal session doesn't sync claude.ai skills when it has no claude.ai credential at all, and a session with only an API key is one such case. Swapping the key for a token alone wouldn't work either: a session with only `CLAUDE_CODE_OAUTH_TOKEN` and no account in `~/.claude.json` also doesn't sync. For this job, Dmitri can store the instructions as a project skill, a `SKILL.md` file in a folder under the repository's `.claude/skills/`, so that they don't depend on syncing.